**I've run Pinterest campaigns for years. My understanding is that Pinterest Ads by Markifact handles ongoing work like budgets and reporting, not just ad creation. Correct?**

Correct, according to the plugin's listing in the Claude marketplace. Pinterest Ads by Markifact relies on Markifact's Pinterest Ads MCP, the component that carries out the work, and the listing says it manages four things: budgets, keywords, audiences and promotions. It also pulls reports, so you can review your Pinterest Ads in Claude as well as adjust them. One condition applies to the management side: the listing states that every change waits for your approval. If you ask for a budget to be raised or a keyword to be changed, that edit is held until you approve it.